**Serving a skill over MCP without listing it**

An MCP (Model Context Protocol) server can offer an Agent Skill, meaning a folder of workflow instructions built around `SKILL.md`, that never shows up in a listing. Enumerability is not demanded of servers, because any skill's URI, such as `skill://git-workflow/SKILL.md`, is readable on its own through `resources/read`. This rule comes from the Skills Extension proposal, SEP-2640, dated 2026-04-23. That proposal reached Final status and now stands as a record of the design as accepted. Later protocol changes do not appear in it, so implementers should check the current specification and its changelog.